Working with the same documents repeatedly in the Claude apps can use up your messages more slowly if the documents are cached. To set this up, gather your core working documents at the start of a project and upload them to the project knowledge section. Later references then weigh less on your usage limits than fresh content would, provided the cache is still active. After a long break the cache will have expired from inactivity, and the content counts fully in the first message you send.